# Decision guide: should an MCP client opt in to the SEP-990 profile?

SEP-990 is a Model Context Protocol (MCP) proposal, created on 2025-06-04, for authorizing MCP clients under an enterprise identity provider (IdP). These questions help a client developer judge whether it applies.

**Is the client used under an enterprise IdP?** That is the setting the profile is designed for. SEP-990 augments the existing MCP OAuth profile with an alternative for use under an enterprise IdP, and MCP clients can opt in when necessary.

**Are users authorizing internal services one at a time?** If people must manually connect and authorize the client for each service within their organization, SEP-990 fits the complaint. Removing that manual step is the benefit it offers to end users.

**Can the client sign users in through the IdP?** The flow begins there. The client redirects the browser to the IdP, where the user logs in. An IdP authorization code comes back through the browser, and the client trades it for an ID Token by sending a token request to the IdP. The client then stores that ID Token, and the user counts as logged in to the client.

**Which text should the implementation follow?** SEP-990 has Final status and is kept as a historical record of the design as it was accepted. Anything that changed in the protocol after finalization is missing from it. A developer can read it to understand the design, but the authoritative requirements are in the current MCP specification and its changelog.